The vault listed in `vaultIDs` supplies the GitHub MCP (Model Context Protocol) server credential to a Claude Managed Agents (beta) session. Mounting the repository is configured apart from it: the `github_repository` entry in `resources` has its own `authorization_token` field. A PHP session that mounts code and also uses the GitHub MCP server fills in both.

```php
$session = $client->beta->sessions->create(
    agent: $agent->id,
    environmentID: $environment->id,
    asyncTools: ['type' => 'enabled'],
    vaultIDs: [$vault->id], // GitHub MCP credential
    resources: [
        [
            'type' => 'github_repository',
            'url' => 'https://github.com/org/repo',
            'mount_path' => '/workspace/repo',
            'authorization_token' => 'ghp_your_github_token', // repository mount
        ],
    ],
);
```